**Which Claude models work with the new computer use toolset?**

When Anthropic announced general availability of the computer use tool, it listed five models as supported with the new toolset version, `computer_toolset_20260801`, on the Claude API:

- Claude Fable 5
- Claude Mythos 5
- Claude Opus 5
- Claude Sonnet 5
- Claude Opus 4.8

Two Opus versions were on the list, Claude Opus 5 and Claude Opus 4.8, alongside one model each from the Fable, Mythos and Sonnet lines. The support statement in the claude.com changelog names the Claude API as the platform, and it describes support as of the announcement that the tool had left beta.